Owen maintains a status dashboard for his company's meeting recorder. He wants it to update when something changes on Zoom's side, and he also wants a refresh button that asks for the current condition on demand.

Zoom RTMS has message types for both, listed under RTMS_MESSAGE_TYPE (the numbered message kinds) in the partner-built Zoom plugin for Claude. The server reports changes with 8 STREAM_STATE_UPDATE when the stream state has changed and 9 SESSION_STATE_UPDATE when the session state has changed. For the button, the client sends a request and the server responds. Session state is requested with 10 SESSION_STATE_REQ and answered with 11 SESSION_STATE_RESP. Stream state is requested with 19 STREAM_STATE_REQ and answered with 20 STREAM_STATE_RESP. The stream request pair does not sit beside the session pair: 10 and 11 cover the session, while 19 and 20 cover the stream.